Off-season has arrived at a ski resort, and the agent that posts a daily snow report should go quiet. Staff may still want to trigger a report by hand after a surprise storm.

The report runs from a scheduled deployment on Claude Managed Agents (beta), so pausing the deployment is the right move. A paused deployment starts no new scheduled runs, while manual runs remain allowed. Archiving the deployment is the other option, but it ends the schedule permanently, which fits only if the report is being retired for good.

Neither action touches a session that is already in progress. It keeps running. Archiving the agent itself does not stop its running sessions either. To halt today's report while it is being written, send the `user.interrupt` event to that session.